Trying to reproduce Anthropic's per-run dollar figures, an engineer at a parking-meter app adds up tokens from her own defect-hunting sessions and cannot tell what else belongs in the total.

In Anthropic's defect-search benchmark, cost means the platform's list cost of each run's Claude Managed Agents sessions. That has two parts: tokens with prompt caching (reuse of repeated context) and session runtime. An extra check on tool calls, part of the evaluation's safety setup, is excluded.

There are exceptions. Five Claude Opus 5.5 runs at `high` effort ran partly with the 1-hour cache duration, whose cache writes cost more, so they were priced only from token counts at 5-minute cache prices. Claude Fable 5.2's own tokens were priced from counts with 5-minute cache writes, and its solo runs omit runtime, under 0.2% of cost.

She should include runtime and note which cache duration her sessions used.